**I was going to reuse one helper that writes `tool_use_id` into both kinds of tool replies for Managed Agents, approvals and results alike. Any problem with that?**

Yes: the field name differs between the two events in Claude Managed Agents (beta header `managed-agents-2026-04-01`). `user.tool_confirmation`, which allows or denies a paused call, points at the call with `tool_use_id`. `user.custom_tool_result`, which returns the output of a custom tool that your client ran, points at it with `custom_tool_use_id`. The value has the same form in both, an event ID prefixed `sevt_`:

```json
{ "type": "user.tool_confirmation", "tool_use_id": "sevt_abc123", "result": "deny" }
```

```json
{ "type": "user.custom_tool_result", "custom_tool_use_id": "sevt_abc123", "content": [{ "type": "text", "text": "No linting errors found." }] }
```

Have the helper choose the key from the event `type` before posting to `/v1/sessions/$SESSION_ID/events`.